**A shortcut to avoid when plugin files won't open**

After a developer complains that Claude can't open a plugin's reference files, a systems administrator considers a quick fix. He would add the plugin's install directory to the list of folders permitted for Claude Desktop Code sessions.

That list is `allowedWorkspaceFolders`, and it is for the folders that Claude works in. Plugin folders should be kept out of it, because a plugin's folder holds hooks and commands that Claude Code runs.

Claude Desktop has a separate route to plugin files. For qualifying plugins, Claude's Read, Grep, and Glob tools can read the install folder outside `allowedWorkspaceFolders`, while Write and Edit are refused there. If the device's Claude Code managed settings set `disableSideloadFlags` to `true`, he should update the device to Claude Desktop 7.37095.0 or later. If reads in local sessions still fail, he can review the plugin and turn it on under `enabledPlugins`.